Raising or removing a limit that your own admin configured restores requests on Claude Platform on AWS without waiting for the month to end; left alone, the block lifts at 00:00 UTC on the first day of the next month. You can recognize this situation by HTTP 400 responses, as opposed to the HTTP 429 of the tier spend cap. It arises when usage reaches an organization or workspace spend limit.